`APIError` in TypeScript, `APIStatusException` in PHP and `*anthropic.Error` in Go each represent an error event, which is an error that the Claude API sends inside a stream after it has started. The other Claude API SDKs have their own counterparts: Java has `SseException`, C# has `AnthropicSseException` and Rust has `StreamError::Event`. In each language, that one type covers all error events regardless of what caused them, so the type alone doesn't reveal the cause.